**Q: I created an agent in Claude Managed Agents and nothing is running. What am I missing?**

You need a session. In Claude Managed Agents (beta), the agent is just the definition: model, system prompt, tools, MCP servers and skills. A session is a running instance of that agent inside an environment, and it is what performs a specific task and generates outputs. The environment is the configuration for where it runs, either an Anthropic-managed cloud sandbox or a self-hosted sandbox.

To get going, create an environment if you haven't yet, then launch a session that references your agent and that environment configuration. From there, you send your user message to the session as an event.